**Q: I need to escalate a stalled decision in the MCP project. Is pinging someone senior with "please weigh in" enough?**

The process asks for more preparation than that. Under SEP-2148, the Model Context Protocol's Contributor Ladder created 2026-01-15, you first document the decision, the options considered and the points of disagreement. You then present that to the escalation authority, meaning the role assigned to your issue type, with a clear ask. For a technical disagreement in a pull request, the first authority is the Maintainer in scope.

The authority responds in one of three ways: it provides binding guidance, requests more information, or escalates further if needed.